**Does Claude Code fullscreen work in tmux? I'd like to wheel-scroll it while I'm typing in a different pane.**

Fullscreen rendering, a research preview in Claude Code, does run inside tmux. Scrolling Claude Code with the mouse wheel while some other pane is the active one requires tmux's mouse mode. Put this line in `~/.tmux.conf`, then reload your tmux config:

```bash
set -g mouse on
```

Two other tmux caveats apply. Fullscreen rendering is incompatible with iTerm2's tmux integration mode, entered with `tmux -CC`, so don't enable it there. Also, tmux releases through the 3.6 series lack synchronized output, and redraws may flicker more under them than they do directly in your terminal.